**Where does the MCP Inspector CLI keep its OAuth client settings, and can I override them for one run?**

In the MCP Inspector CLI and TUI, the install-level client config defaults to `~/.mcp-inspector/storage/client.json`. Point elsewhere with `--client-config <path>` or its fallback variable `MCP_CLIENT_CONFIG_PATH`, which `mcpdo` (the package's separate, experimental connection client) also reads.

Three flags override `client.json`:

- `--client-id <id>` sets the OAuth client ID for a static client.
- `--client-secret <secret>` sets the secret for confidential clients.
- `--client-metadata-url <url>` sets the CIMD metadata URL.

```bash
mcp-inspector --cli --server-url https://api.example.com/mcp --transport http \
  --client-id my-client --method tools/list
```

None of those three has an environment-variable equivalent. The web client takes these settings through its Client Settings dialog.